**Setting up Claude's Fulfil connector: one shared address for everyone, or ours?**

Yours. With the Fulfil connector for Claude, each merchant connects to their own Fulfil subdomain, as Fulfil's listing in the Claude marketplace states. Fulfil is an ERP for growing e-commerce brands, and the connector lets Claude answer questions and do work from a merchant's Fulfil records. Once connected, requests run as the signed-in user over OAuth, with that user's permissions, model access and record rules in Fulfil.